**Q: I assumed that more tool calls would mean a steady stream of notes for my UI. But my Claude Fable 5.2 agent chats at first, then runs a long string of tools in silence. Why?**

That assumption doesn't hold. Progress updates are the short notes written between tool calls, returned as `thinking` blocks, and Claude Fable 5.2 (`claude-fable-5-2`) writes fewer of them in long chains of tool calls. An agent deep in a multi-step job can therefore go quiet while it is still working. No tool call is guaranteed a note.

You can request updates in the system prompt, or remind the agent once it has been silent for several steps. Also check your settings: the default `display` is `"omitted"`, which leaves update blocks empty. Using `display: "updates"` requires the `thinking-display-updates-2026-08-18` beta.